A short plan of typically 400-700 text tokens is all that the advising model generates when a cheaper Claude model consults it mid-task. The full output comes from that cheaper executor model at its lower rate. For this reason, Anthropic says, the total stays well below the cost of having the advisor model do the job end-to-end. The billing rule behind the claim is that advisor tokens follow advisor model rates and executor tokens follow executor model rates, which is how Anthropic priced the advisor tool at its April 2026 beta launch on the Claude Platform.